**Slash-command matching on Enter in Claude Code**

Slash commands in Claude Code changed how they respond to Enter in version 2.1.236, released on August 19, 2026. Pressing Enter on a mistyped command, or on a command that is unavailable in the current session, began reporting the problem instead of running the closest fuzzy match. The change had an exception: prefixes and aliases of commands still run.